Before asking for a new tool, a regional sales manager at a medical-equipment distributor wrote down where her reps spend their days: reading up on customers, getting ready for calls, going over deals, checking the pipeline, and keeping records current. She wanted to see how much of that list one add-on could handle.

The Salesforce in Claude plugin, which Anthropic announced in beta on September 15, 2026, comes with 37 skills that cover a seller's daily work. The areas match her list item for item: account research, call prep, deal reviews, pipeline dashboards, and CRM updates, where CRM is the customer-record system, here Salesforce. The plugin was built with Salesforce and works with the seller's accounts, opportunities, and pipeline under that seller's existing Salesforce permissions.